List Session Resources, a beta Claude API endpoint that lists a Managed Agents session's resources, can be called with curl at `api.anthropic.com`. The example request sets `anthropic-version` to `2026-10-21`, sets `anthropic-beta` to `managed-agents-2026-04-01`, and passes the API key as a bearer token in the `Authorization` header:

```bash
curl https://api.anthropic.com/v1/sessions/$SESSION_ID/resources \
    -H 'anthropic-version: 2026-10-21' \
    -H 'anthropic-beta: managed-agents-2026-04-01' \
    -H "Authorization: Bearer $ANTHROPIC_API_KEY"
```